**Q: If a few requests in my Claude eval got answered by a different model than I requested, can I keep those scores? And wouldn't I have noticed anyway?**

Discard them, because a score served by the wrong model measures nothing about the model you meant to test. You also can't count on noticing. A silent substitution, such as a provider fallback or capacity reroute, may not surface anywhere else in your run.

The main defense is to assert the response's `model` field on every call, allowing only documented alias-to-snapshot resolution. As a second check, if your provider exposes usage or billing records, compare them once in aggregate against what your eval recorded. That cross-check is a single pass over the totals and doesn't need repeating per call.